**All seven EFS roles in my customer's account have similar names, yet Terraform shows two resource blocks. Are the two groups independent?**

They share a naming pattern, and one group depends on the other. The Amazon S3 Terraform setup file for Claude Platform's Enterprise Frontier Safeguards (EFS) names every role `anthropic-efs-<role_digest>-<role>`. `aws_iam_role.anthropic` holds the five roles for retained data, and `aws_iam_role.transcripts_and_review` holds the transcripts and review roles.

```hcl
for_each   = local.transcripts_and_review_roles
depends_on = [aws_s3_bucket_policy.retention, aws_iam_role.anthropic]

name        = "anthropic-efs-${local.role_digest}-${each.key}"
```

Those lines come from the second block. Its `depends_on` lists the bucket policy and the five retained-data roles, so destroying those five removes the transcripts and review roles too.